An executor model under a tight output limit and a task budget can still trigger advice that neither constraint restricts. With the Claude API's beta advisor tool, the advisor model's tokens come from a separate sub-inference. They fall outside the request-level output ceiling, which applies to the executor alone, and they consume nothing from the executor's task budget. A developer who wants to bound the advisor's output in a Messages API request has to place the limit on the tool itself, by setting `max_tokens` in the `advisor_20260301` tool definition.